Enterprises that want to speed up their AI transformation can read about strategies that come from Anthropic's customers and from teams inside Anthropic. Anthropic collected those strategies, which it calls proven, in a guide about AI agents hosted among the resources on claude.com. The guide's full title is "Building Effective AI Agents: Architecture Patterns and Implementation Frameworks".